**Doing an inventory of our model config. Which Sonnet and Haiku versions are supported for refusals and fallback on Claude Platform? The full list would help too.**

Two Sonnet models and one Haiku model are supported, out of twelve in total. Refusals are declined requests that return `stop_reason` set to `refusal`, and fallback sends such a request to another model. By family, the supported IDs are:

- **Sonnet:** `claude-sonnet-5-6`, `claude-sonnet-5-5`
- **Haiku:** `claude-haiku-5-5`
- **Opus:** `claude-opus-5-6`, `claude-opus-5-5`, `claude-opus-5`
- **Fable:** `claude-fable-5-2`, `claude-fable-5-1`, `claude-fable-5`
- **Mythos:** `claude-mythos-5-2`, `claude-mythos-5-1`, `claude-mythos-5`

Match on the exact ID instead of the family name. One separate limit to remember: server-side fallback, which is in beta, lets you name only permitted models.